Midway through a long-running Slack direct message (DM) with her co-instructor, Beatriz types `@Claude` to get help with a lesson plan. Claude stays silent, and Slack shows a notice: "Agents can only be added at the start of direct messages." She drafts a request asking the school's Claude admin to switch on whichever setting is missing.

No such setting exists for Claude Tag, Anthropic's Claude agent in Slack. Slack adds an agent such as Claude to a DM only when the DM is created, so a mention in a DM that already exists with someone else never reaches Claude. The rule is Slack's rather than a Claude setting, and her Claude admin can't change it. Beatriz can drop the request and continue elsewhere, either in a private channel that includes Claude or in a one-to-one DM with Claude.